A redeploy wiped out the only reference to a bulk job. The developer of a job-board site had sent Claude a pile of postings to rewrite, kept the returned object in a local variable, and assumed the Ruby process would still be alive when the work finished.

A Message Batch, the Claude API's way of submitting many requests together, can take up to 24 hours to process. The ID that `client.messages.batches.create` returns in the Claude Ruby SDK therefore needs to be stored somewhere that outlasts the script. Later calls all take that ID.

```ruby
batch = client.messages.batches.create(requests: requests)
File.write("batch_id.txt", batch.id)

# later, in another process
id = File.read("batch_id.txt")
status = client.messages.batches.retrieve(id).processing_status
```

Once `status` equals the Symbol `:ended`, the same ID goes to `client.messages.batches.results_streaming` to read the replies.